Claude Slides is Claude's tool for presentations. It builds on-brand decks from notes, reports, or an existing conversation, and it exports the finished deck to PowerPoint or PDF. Presentations now belong to this dedicated tool rather than to Claude Design, which covers designs, prototypes, and interactive microsites. Admins find a separate setting for Claude Slides in Organization settings > Artifacts.